How much Security posture history can a new integration load from the Compliance API Activity Feed? With no daily re-read start time recorded yet, it is free to place `created_at.gte`, the earliest `created_at` to read, as far back as it needs. Two limits apply. Changes made before the feed started recording Security posture activities for the organization are not in it. The other limit is retention, since the feed keeps activities for 6 years.